**`reason` on `claude_skill_auto_disabled`**

The `reason` field explains why an automatically enabled skill was automatically turned off for a member. It is required on the `claude_skill_auto_disabled` activity of the Claude Compliance API (`GET /v1/compliance/activities`) and has three values:

- "content_changed": a change to the skill was saved or attempted, or the skill was scanned again, and it could not be confirmed as still eligible to be on automatically
- "auto_enable_reverted": Anthropic turned off skills that had been turned on automatically, not in response to a change to this skill
- "unspecified"